Jaime DeLanghe, Slack's Chief Product Officer, described the start of her week to Anthropic: "It’s Monday morning, and I’ve just had my daily briefing that an agent has built for me.” Also waiting for her review were a recap of the previous week's product workshops with flagged escalations, a report on AI developments across the web, briefings for the day's meetings, and a stale bio she had handed to an agent to rewrite.